Gluing strings together with `+` and `&`, a student building a campus lost-and-found board has lost track of what the Claude login link must contain.

Sign in with Claude, a beta feature whose parameters can change, takes eight query values at its authorization endpoint. Python's `urlencode` assembles them, given the app's `CLIENT_ID` and `REDIRECT_URI`:

```python
import secrets
from urllib.parse import urlencode
from authlib.oauth2.rfc7636 import create_s256_code_challenge

AUTH = "https://auth.claude.com"
state = secrets.token_urlsafe(32)
nonce = secrets.token_urlsafe(32)
code_verifier = secrets.token_urlsafe(64)
code_challenge = create_s256_code_challenge(code_verifier)

query = urlencode({
    "response_type": "code",
    "client_id": CLIENT_ID,
    "redirect_uri": REDIRECT_URI,
    "scope": "openid email",
    "state": state,
    "nonce": nonce,
    "code_challenge": code_challenge,
    "code_challenge_method": "S256",
})
authorize_url = f"{AUTH}/oauth/authorize?{query}"
```

She runs this on every click, stores `state`, `nonce` and `code_verifier` with the browser session, and answers with a 302 to `authorize_url`. The PKCE code verifier never appears in the URL; only its `S256` hash, the challenge, does.